New to a museum's digital team, an analyst wants to see which collections of tables exist in the project, check who has access to one, and create another for his own work.

Those collections are BigQuery datasets, and the bigquery-api skill in claude-tag-plugins lists the REST calls. `GET /projects/{p}/datasets` lists them, with `all` to include hidden ones, `filter` in the form `labels.key:value`, plus `maxResults` and `pageToken`.

`GET /projects/{p}/datasets/{d}` returns one dataset's `location`, `defaultTableExpirationMs`, `labels` and `access[]`, its ACLs (access control lists).

Creating one is a `POST`:

```
POST /projects/{p}/datasets
{"datasetReference": {"projectId": "p", "datasetId": "d"}, "location": "US"}
```

The body also takes `description`, `defaultTableExpirationMs` and `labels`.